Prompts are the user-controlled primitive of the Model Context Protocol (MCP). An MCP prompt is a predefined workflow, and user actions trigger it. Users decide when to run one through interactions with the UI, such as clicking a button, selecting a menu item or using a slash command. Tools, by contrast, are controlled by Claude, and resources by the application code.